A support engineer wants to see what a streamed reply looks like on the wire before any library has parsed it. The shared accumulator fixtures in anthropics/anthropic-sdk-php, the repository of the Anthropic SDK for PHP, contain such recordings. They are test cases for the code that folds stream events into one message, and each `<case>.txt` file is the captured raw HTTP streaming response, verbatim.

The file starts with a status line, followed by the response headers and a blank line. After that comes the `text/event-stream` body, made of `event:`/`data:` frames, including `ping` and `message_stop`. It is what a command of this form writes to a file (the start of the URL is abbreviated):

```sh
curl -N -D - .../v1/messages
```

He can find these captures under `ga/` and `beta/` inside `fixtures/`.